**Q: I listed our organization's keys through the Claude API and the admin keys aren't in there. I assumed an unfiltered list shows everything. Is this a bug?**

It is expected behavior. The List API Keys endpoint, `GET /v1/organizations/api_keys`, lists Admin API keys only if you ask for them, so a request with no type filter leaves them out.

Key type is controlled by the optional array query parameter `key_types[]`. It accepts four values:

- `"legacy_admin"`
- `"legacy_workspace"`
- `"service_account"`
- `"user"`

Because `key_types[]` is an array, a single request can name more than one type. The square brackets are part of the parameter's name.